A team running a tutoring-content generator on Claude Platform on AWS removed its Amazon S3 bucket's IAM roles last month. A new admin sees the bucket in a workspace's settings, selects it, and takes the successful save as proof that it works.

The save proves nothing here. With customer-owned storage for Enterprise Frontier Safeguards (EFS, in beta), a bucket shows as **Draining** when a workspace once used it and none does now. On Claude Platform on AWS, or when the roles have fixed names, Anthropic doesn't check a **Draining** bucket before the save. The save can therefore go through although Anthropic can't write to the bucket.

A bucket whose roles are gone shouldn't be selected until they're back. With Terraform, a later apply recreates them. With CloudFormation, redeploying the template doesn't restore access, so the admin contacts the Anthropic account team first.